**Strict sandbox mode in Claude Code**

Strict sandbox mode turns off the retry outside the sandbox, the Claude Code feature that limits filesystem and network access for Claude's shell commands. By default, when the sandbox blocks a command, Claude can still ask to run it again outside the sandbox, and that request goes through the normal permission flow. With strict mode on, that retry is unavailable. The setting is in the **Overrides** tab of `/sandbox`.